A Zoom Contact Center integration on Android should not assume that one engagement lasts forever. When a context-switch event arrives, draft and chat workflow state should survive it, and each active engagement should have its service and channel state kept separate from the others. To support this, the Contact Center Android 5-Minute Preflight Runbook in the Zoom plugin for Claude recommends tracking state by `engagementId`.